**Where Zoom Meeting SDK signing credentials come from**

To generate a Zoom Meeting SDK signature, an app needs an identity for the issuer and a secret for signing. A developer finds the pair in one place, by opening Zoom Marketplace, then the Meeting SDK app, then App Credentials. The partner-built Zoom plugin for Claude (in anthropics/knowledge-work-plugins on GitHub) stores the issuer identity as `ZOOM_SDK_KEY` and the signing secret as `ZOOM_SDK_SECRET` in its Meeting SDK reference. Neither is optional, and the same reference says to keep the secret out of frontend and mobile clients.